**I assumed `axt-verify` downloads Anthropic's current signing key from the Compliance API on each run, so a key rotation needs nothing from me. Correct?**

No, a rotation does require action. `axt-verify`, Anthropic's open-source verifier for the Access Transparency transparency log (beta), never asks the API which key to trust. Every release ships with one or more log signing keys built in, taken from the key fingerprints that Anthropic publishes. Those built-in keys are what it uses to check the signature on a checkpoint, the signed statement that commits to the log's entries so far.

Because trust is fixed per release, a new key arrives through a new binary. When Anthropic rotates a key, upgrade on the switch date to the `axt-verify` release that carries the new key.